# How to make a first tenant-wide request to the Claude for Government Compliance API

These steps retrieve audit events for every organization in a Claude for Government tenant. The key must be created by a tenant administrator, because nobody else can open the tenant admin portal.

1. **Create the key.** In the tenant admin portal, go to **Settings > Admin API keys**. Under **This key can read**, select **Compliance activity feed**, type a name and click **Create key**. If the portal has **Settings > Compliance API keys** instead, a name is all that a new key there needs.
2. **Copy it before clicking Done.** The key is shown only once. Like a key made in the organization admin portal, it never expires, and it is rotated or revoked on the page where it was made.
3. **Find the host.** Use the domain name in the address of the organization admin portal. An Anthropic representative can supply it if there is doubt.
4. **Pick a time window, if one is wanted.** `since` (also written `created_at.gte`) sets the earliest event time and `until` (also `created_at.lte`) sets the latest. Both are optional and take an RFC 3339 timestamp or epoch seconds. `created_at.gt` and `created_at.lt` give exclusive bounds.
5. **Send a GET request** to the fixed path, with the key in `x-api-key`:

```http
GET https://<claude-for-government-host>/gateway-api/v1/compliance/activities?since=2026-07-01T00:00:00Z&until=2026-07-02T00:00:00Z
x-api-key: <your-compliance-api-key>
```

A hand-built URL whose timestamp has a `+` in its offset must write that character as `%2B`, as in `since=2026-07-01T00:00:00%2B02:00`.

Only the latest 30 days of activity are available. A `since` value further back than that is handled as though it were 30 days ago.